**How do I find connector calls in Cowork and Claude Code transcripts from the Compliance API?**

Match on the tool name. In local Cowork and Claude Code sessions, which run on users' machines and which Claude Enterprise organizations retrieve through the local session messages endpoint, each connector (MCP server) tool is called under its own name. That name is the `name` field of the `tool_use` block and follows this pattern:

```text
mcp__<server>__<tool>
```

A name filter doesn't carry over to Claude Science. No block in a Claude Science transcript is named after a connector, because its connector calls sit inside code in the `input` of `repl` `tool_use` blocks. Use the session's `product_surface` (`cowork`, `claude_code` or `claude_science`) to choose the approach.